**Users say our Claude feature felt slow yesterday, and my manager wants next quarter's spend estimate too. We're on Microsoft Foundry. Do I need to build my own tooling?**

Standard Azure services cover both requests. For the slowness report, start with Azure Monitor, which tracks latency, error rates and API usage for Claude in Microsoft Foundry. To dig into the calls themselves, Azure Log Analytics lets you query and analyze request/response logs. The spend estimate belongs in Azure Cost Management, where you monitor and forecast costs tied to Claude usage. Azure's logging services are configured within your Azure subscription, so check there to see what your team has enabled.